# Which version and setting a project needs to run an iOS app

Claude Desktop v1.24012.0 is the minimum for Claude Code Desktop's iOS Simulator pane, a macOS public beta that streams a simulated device beside the conversation. A higher version, v19.28495.0 or later, applies when the iOS test starts from Projects, where Claude works in the cloud by default. The pane's other prerequisites still hold, including macOS 15 or later and Xcode with the iOS platform. Members of a Team or Enterprise organization have one more condition to check: the organization must have Remote Control on, since that feature lets Claude work on the Mac.